**Delays to expect when connecting identity systems to Claude Enterprise**

A change made in Microsoft Entra ID may take a while to show up in a Claude Enterprise organization, because Entra ID pushes updates roughly every 40 minutes; Okta does so more often. That interval belongs to SCIM provisioning sync. A DNS change often applies within 10 minutes but should be given 24–48 hours to spread globally, which is the timeline for domain verification. A forced logout and new login for existing users is the effect of turning on single sign-on (SSO).